A job board wants its review dashboard filled automatically with suspicious postings. Its developer sends thirty postings at once to `claude-haiku-4-5-20251001` on the Claude API, asks "which of these are a problem?", and then picks the answer apart with regular expressions.

The batch moderation pattern removes that step by having the prompt specify the output. With each posting wrapped as `<message id=...>`, the prompt tells Claude to respond with only a JSON object listing the messages that contain violations:

```text
Respond with ONLY a JSON object, using the format below:
{
  "violations": [
    {
      "id": <message id>,
      "categories": [list of violated categories],
      "explanation": <Explanation of why there's a violation>
    }
  ]
}
```

Each entry tells the dashboard which posting was flagged, which unsafe categories it violates and why. Inside a Python f-string the braces are doubled as `{{` and `}}`. The prompt also rules out markdown formatting and code fences.